**Once federation hands me an access token, I can call anything in the Claude API, correct?**

Not necessarily. A successful Workload Identity Federation exchange gives you a token with a specific scope, and a Claude API request returns 403 when that scope doesn't grant access to the endpoint you called. The setting to review is `oauth_scope` on the federation rule, so check whether it covers the endpoint in question. You can see what was granted in the response from `POST /v1/oauth/token`, whose `scope` field holds the OAuth scope granted by the matched rule. A 403 here is distinct from the exchange's own `401 authentication_error`, which means no token was minted.